Articles about known issues, performance issues and common errors share one home in a suggested knowledge base hierarchy: the Troubleshooting category, whose subcategories are named Common errors, Performance issues and Known issues. Plans and pricing, Billing questions and Account management are grouped separately, under Billing & Account. Both groupings are suggestions from /kb-article, the skill in Anthropic's customer-support plugin that drafts knowledge base articles from resolved issues.